**Q: How can I be getting 401 Unauthorized when my request has no API key in it at all? It's a flagged message read that worked earlier.**

A flagged message read on the Compliance API can authenticate with an access token, and in that case it needs no API key. The 401 then refers to the token: it is invalid, expired or revoked. Expiry or revocation would explain a read that succeeded earlier and fails now, so check the token rather than your keys.

This differs from ordinary Compliance API requests. There, sending no key returns a 404 (Request not authenticated) on every endpoint except organization settings and Security posture, and a 401 points to a Compliance Access Key or Admin API key that failed to authenticate.